**Which data types get configs, samplesheets and documentation**

RNA-Seq, ATAC-seq and WGS/WXS are the library strategies for which Anthropic's bio-research plugin supplies pipeline configs, samplesheet generation and documentation. A study with RNA-Seq data is matched to nf-core/rnaseq, one with ATAC-seq data to nf-core/atacseq, and one with WGS/WXS data to nf-core/sarek. The matching is automatic and based on library strategy. These three are the fully supported pipelines of the plugin's nextflow-development skill; other pipelines it suggests need manual setup.